# Closing out a project: an inventory procedure for Managed Agents memory stores

When a project ends, its memory stores are still in the workspace. This procedure retires them. Memory stores are a beta feature of Claude Managed Agents that holds agent memories across sessions, and the snippets use a Python SDK client named `client`.

**Take a complete inventory.** A default listing leaves archived stores out, so request them explicitly:

```python
for memory_store in client.beta.memory_stores.list(include_archived=True):
    print(memory_store.id, memory_store.name, memory_store.archived_at)
```

Java and PHP name the option `includeArchived`, while C# and Go name it `IncludeArchived`.

**Archive what should stay readable.** With `store` as the chosen store:

```python
client.beta.memory_stores.archive(store.id)
```

The store turns read-only and new sessions can no longer attach it. No unarchive operation exists, so skip this step for any store that a future session must attach.

**Delete what nobody needs.** `DELETE /v1/memory_stores/{memory_store_id}` is permanent. It removes the store, every memory in it and every version (the immutable snapshots of past changes). Export versions through the API beforehand if the history matters.

From a terminal, the command is `ant beta:memory-stores delete`. Python and Ruby programs call `client.beta.memory_stores.delete()`, and Rust uses `client.beta().memory_stores().delete()`. The camel-case forms are `client.beta.memoryStores.delete()` in TypeScript, `client.beta().memoryStores().delete()` in Java and `$client->beta->memoryStores->delete()` in PHP. Go and C# share `client.Beta.MemoryStores.Delete()`.

**Verify.** Run the inventory loop again with `include_archived=True`. Archived stores still appear in it, and deleted stores don't.

Scripts that set beta headers by hand send `agent-memory-2026-07-22` on these calls, except on Amazon Bedrock, which uses `managed-agents-2026-04-01`. Sending both headers on one memory store request returns a 400 error.